Searching a codebase for Claude Haiku 4.5 calls on the Claude API means looking for two strings, the dated `claude-haiku-4-5-20251001` and the shorter `claude-haiku-4-5`. Both get the same replacement when the code moves to Claude Haiku 5.5. The newer model has no dated spelling and no alias alongside its fixed ID, so every match becomes one value:

```text
claude-haiku-4-5-20251001  ->  claude-haiku-5-5
claude-haiku-4-5           ->  claude-haiku-5-5
```

That value, `claude-haiku-5-5`, is the complete Claude API model ID.